**Cheat sheet: three ways to send a JSON outputs request to Claude**

JSON outputs constrain Claude's response to a schema. Every route ends at one request field, `output_config.format`, containing `type: "json_schema"` and a `schema`.

**Raw HTTP.** Send the request to `https://api.anthropic.com/v1/messages` with three headers:

```text
content-type: application/json
anthropic-version: 2026-10-21
Authorization: Bearer $(ant auth print-credentials --access-token)
```

The shell substitution inserts the access token from the CLI sign-in. CI jobs and similar workloads use a Workload Identity Federation token instead, and a Developer API key can stand in for the token. Read the JSON from the response's text content block.

**`ant` CLI.** Write the body as YAML after `ant messages create <<'YAML'`:

```bash
ant messages create <<'YAML'
model: claude-opus-5-6
max_tokens: 1024
messages:
  - role: user
    content: Extract the venue. The offsite is at Harbor Hall, lunch included.
output_config:
  format:
    type: json_schema
    schema:
      type: object
      properties:
        venue: {type: string}
        lunch_included: {type: boolean}
      required: [venue, lunch_included]
      additionalProperties: false
YAML
```

The JSON again comes back in the text content block.

**Anthropic Python SDK.** Define a Pydantic class and call the recommended method, `client.messages.parse()`:

```python
from pydantic import BaseModel
# ...

class Offsite(BaseModel):
    venue: str
    lunch_included: bool

client = Anthropic()

response = client.messages.parse(
    model="claude-opus-5-6",
    max_tokens=1024,
    messages=[{"role": "user", "content": "Extract the venue. The offsite is at Harbor Hall, lunch included."}],
    output_format=Offsite,
)
print(response.parsed_output)
```

This route differs from the other two in who does the work. The SDK helper sets `output_config.format` from the class passed as `output_format`, and the result is read, already parsed, from `response.parsed_output`.